**Who can a member share a Claude chat with?**

Four questions about chat sharing map to four booleans in the Compliance API's effective organization settings. Can members share chats at all? See `claude_ai_chat_sharing_enabled`, labeled "Share chats". Can a chat go to everyone in the organization? See `claude_ai_chat_org_sharing_enabled`, labeled "Share chats with everyone in your organization", and note that another restriction may still prevent it. Can people outside the organization receive one? That is `claude_ai_chat_external_sharing_enabled`. Can chats that use connectors be shared? The label is "Share chats that use connectors" and the name is `claude_ai_integration_sharing_enabled`.